Halfway through a release, Naveen Nnamdi's Owner switched the `release-*` Slack channels to the company's runners. Naveen kept working with Claude in the session he had opened that morning and wondered why it hadn't moved.

That is expected in Claude Tag. The self-hosted environment chosen on a channel rule, a rule that matches channels by name pattern, applies to new sessions in matching channels. A session that is already running stays on the environment it started on. To try the new setup, Naveen starts a new thread in the channel.

Renaming works the same way. If `release-march` is later renamed `archive-march`, its new sessions follow whichever rules match the new name, and the `release-*` rule no longer picks their environment.